**Q: I figured the commercial-legal setup would fill in my details from past Claude chats and my home-directory CLAUDE.md to save time. Does it?**

It does not. The cold-start-interview skill in Anthropic's commercial-legal plugin tells Claude to build a fresh professional profile only from your typed answers and the documents you explicitly share. Personal Claude history, unrelated conversations, the home-directory CLAUDE.md, prior sessions and user memory are all excluded as inputs.

Something relevant may surface in the current conversation, such as a company name you mentioned earlier. In that case the skill instructs Claude to ask before using it. Nothing personal is to go into the team practice profile unless you type it or approve it.